# Worked Example: Connecting Limble CMMS

A plant runs maintenance in Limble CMMS (a computerized maintenance management system) and wants Anthropic's Claude for Manufacturing plugin to read it. Limble is not among the plugin's four supported connectors, so the custom-connector skill's seven-tier access ladder applies. This is the skill's own example of Tier 1, where the vendor already publishes an MCP (Model Context Protocol) server.

**Finding.** Limble hosts an MCP server at `mcp.limblecmms.com`, authenticated with an API client ID and secret, so nothing needs building. The skill treats this tier as the best available outcome and the most common good one, yet also the likeliest to be missed, because several manufacturing vendors released MCP servers quietly.

**Output.** At Tier 1 the skill has Claude write system-specific setup instructions and never code. They name exactly where credentials are generated, recommend read-only scope unless a write is genuinely needed, check whether the customer's plan tier includes the MCP and say what to do if it does not, state where credentials are entered with an explicit instruction not to paste them into the chat, and finish with a test call showing real records.

**Setup.** A Limble admin creates the credentials in Limble's admin settings and they go into connector settings, not the conversation. The connection then provides assets, maintenance work orders, maintenance history and PM (preventive maintenance) schedules.

**Ceiling.** The only loss at Tier 1 is what the vendor's MCP does not expose, and it should be stated up front. According to the skill, Limble's public setup guide does not confirm write scope for closing out or updating work orders, so the plan is read-only. For that reason the `breakdown-diagnosis` skill drafts an update for the technician to apply instead of changing the ticket. Write access, if it proves available, is an upgrade and not a redesign.